An Admin who needs to remove an organization from Claude Console begins by logging in with their Console Admin account. From there the Admin opens platform.claude.com/settings/organization, which is the Organization page. The control that begins the deletion flow on that page is red and is labeled "Delete organization"; confirmation steps follow after the Admin clicks it.